**Q: What was new in Anthropic's "Advancing Claude for Excel and PowerPoint" announcement?**

Three updates were announced. First, Claude for Excel and Claude for PowerPoint started sharing conversation context across open Excel and PowerPoint files. Second, skills, which are saved workflows that run as a one-click action, became available inside both add-ins. Third, the add-ins became available through three cloud platforms: Amazon Bedrock, Google Cloud's Vertex AI, and Microsoft Foundry.

According to Anthropic, these updates let Claude move between tasks, spreadsheets, and slides, so users can work with a higher degree of efficiency and quality without having to re-explain things at every step.